A head of security asks whether the Claude Security plugin for Claude Code could hand her team a patch that its own verifier was unsure about, or one that left the exploit reachable some other way.

The script that renders the patch files, `patch_artifacts.py`, checks for that in `patches.json`, the working record written by the Security Lead agent. It refuses the record, with exit code 1 and a message naming the field, when a unit with status `patch_written`:

- lacks one of the claims `targeted`, `no_new_vulnerability` or `behaviour_unchanged`;
- has any claim whose state is not `CONFIDENT`;
- omits `untested` or `attack_paths`;
- carries an attack path that is not set aside.

A written patch with an `UNSURE` claim therefore fails, and so does one with an `opened` or `still_reachable` path. Only `set_aside` paths may accompany it.